`model` is the optional frontmatter field that selects which model a Claude Code subagent runs on. Valid values are the aliases `sonnet`, `opus`, `haiku` and `fable`, a full model ID such as `claude-opus-5-5`, or `inherit`. If the field is absent, Claude Code chooses by the subagent model order, the ranking it applies to the sources that can set a subagent's model.

```yaml
---
name: code-reviewer
description: Reviews code for quality and best practices
model: sonnet
---
```